**Troubleshooting: plan edits in the synthetic test data notebook**

These entries cover the Claude Cookbook's Python notebook "Generate synthetic test data for your prompt template" (Claude API, Anthropic Python SDK, `claude-sonnet-5-5`). The plan is the text Claude writes about how to fill the template's variables, kept in `planning_text`.

*Symptom: the edit seems to have had no effect.* The notebook edits the plan with `planning_text.replace(old, new)`, using "each with a question and answer format" as the old phrase. Your generated plan may phrase things slightly differently, and Python's `replace` returns the string unchanged when the phrase is absent. Run `print(planning_text)`, pick wording that appears there, and rewrite the call.

*Symptom: the printed plan is identical after every generation.* This is intended. The parsing code saves a plan only when none is stored yet:

```python
planning_match = re.search(r"<planning>(.*?)</planning>", result, re.DOTALL)
if planning_match and not planning_text:
    planning_text = "<planning>\n" + planning_match.group(1).strip() + "\n</planning>"
```

The variable starts as `None`, is filled after the first response, and is left alone from then on, which protects both the original plan and any edits.

*Symptom: the stored plan begins with a `<planning>` tag.* That is also by design. The regular expression captures only the inner text, and the third line above wraps it in opening and closing tags again after trimming whitespace.

*Symptom: a case made under the old plan is still being passed as an example.* Generated cases accumulate in the list `USER_EXAMPLES`. To try the edited plan from a clean start, clear that list and leave the plan in place before calling the generation helper:

```python
USER_EXAMPLES = []
result = get_test_data(prompt_template, USER_EXAMPLES, planning_text)
```